**The Everywhere switch on a Claude Tag bundle**

**Everywhere** is a switch on a Claude Tag bundle that affects where the bundle applies. With it on, the bundle reaches sessions started at claude.ai/code. It also reaches cloud sessions in Anthropic-hosted environments, where the request hook of your self-hosted Agent Proxy (public beta, for Claude Code) doesn't run. Look at this switch when you add a credential to a bundle, and when you rely on an existing bundle for self-hosted runners behind the proxy.